**Q: Want workflows only, no ad hoc delegation. Config?**

Use the `multiagent_20261001` type and disable `subagents` explicitly. In Claude Managed Agents (beta), that type turns on both `workflows` (dynamic workflows, where the agent writes a program that runs many agents in the background) and `subagents` (direct delegation) by default, so enabling `workflows` alone leaves delegation active. With the Python SDK:

```python
agent = client.beta.agents.create(
    name="Contract Reviewer",
    model="claude-opus-5-6",
    system="You review contracts. When you're asked to review more than a few contracts, start a workflow run.",
    tools=[{"type": "agent_toolset_20260401"}],
    multiagent={
        "type": "multiagent_20261001",
        "workflows": {"type": "enabled"},
        "subagents": {"type": "disabled"},
    },
)
```

Drop the `subagents` line if you later want both mechanisms on a new agent. This configuration can't be used on Amazon Bedrock, where the `multiagent` block accepts only the `coordinator` type.